# IAM gaps in the CDK stack of the Long-Horizon Coding Agent Demo

The archived Anthropic repository `anthropics/riv2025-long-horizon-coding-agent-demo` defines its AWS infrastructure as a CDK (Cloud Development Kit) stack in `infrastructure/lib/claude-code-stack.ts`. According to the repository's `LEARNINGS.md`, the stack has two permission gaps affecting the AgentCore execution role.

The first gap concerns ECR, the container registry that holds the Docker image. The stack gives the execution role no ECR read permissions, so each new deployment needs a manual inline policy. `LEARNINGS.md` proposes generating the policy alongside the others:

```typescript
// Within the agentCoreRoleName block:
new iam.Policy(this, 'AgentCoreECRPolicy', {
  statements: [new iam.PolicyStatement({
    effect: iam.Effect.ALLOW,
    actions: [
      'ecr:GetAuthorizationToken',
      'ecr:BatchGetImage',
      'ecr:GetDownloadUrlForLayer',
    ],
    resources: ['*'],
  })],
  roles: [agentCoreRole],
});
```

The second gap is a resource pattern that is too narrow. The generated `AgentCoreBedrockInvokePolicy` uses `anthropic.*`, and that pattern does not match Bedrock cross-region inference profiles, which are named `us.anthropic.*`. `LEARNINGS.md` says the stack itself must be fixed so that it works without manual patching, and it proposes this statement:

```typescript
new iam.PolicyStatement({
  effect: iam.Effect.ALLOW,
  actions: ['bedrock:InvokeModel', 'bedrock:InvokeModelWithResponseStream'],
  resources: [
    `arn:aws:bedrock:*::foundation-model/us.anthropic.*`,
    `arn:aws:bedrock:*::foundation-model/anthropic.*`,
    `arn:aws:bedrock:*:${this.account}:inference-profile/*`,
    `arn:aws:bedrock:*::foundation-model/*`,
  ],
})
```

Both gaps show up in the document's checklist for new forks. After the second `make deploy-infra` pass, the deployer adds inline policies to the execution role for ECR, for Bedrock inference profiles and for CloudWatch Logs, and adds SSM permissions if they are not already present. The repository's README advises anyone adapting the code to review its IAM policies against their own threat model before deploying to an account that holds real workloads or data.